**Sanitizing user-supplied strings before they reach `ant`**

Someone fills in a form, your script places the value in a request body, and the value happens to be `@./notes.txt`. Anthropic's `ant` CLI would then send the contents of that local file to the Claude API in place of the typed text. The cause is the `@file` reference feature, which swaps any stdin-body string starting with `@` for the file it names. Before passing untrusted text on stdin, escape the leading `@` in each string; in JSON the escaped form is `\\@`.